A release script for a language-tutoring app posts a chat note each time the tutor's instructions change. The developer keeps a counter in a text file and adds one per release, and the counter has drifted after a few manual edits.

The counter is unnecessary with Claude Managed Agents (beta), where an agent is the stored, versioned configuration of model, system prompt and tools. In the Go SDK, `client.Beta.Agents.Update` returns two values: the updated agent and an error. Once the error is checked, the new version number is available as the integer `updatedAgent.Version`.

```go
updatedAgent, err := client.Beta.Agents.Update(ctx, agent.ID, anthropic.BetaAgentUpdateParams{
    Version: anthropic.Int(agent.Version),
    System:  anthropic.String("You are a patient Spanish tutor."),
})
if err != nil {
    panic(err)
}
fmt.Printf("New version: %d\n", updatedAgent.Version)
```

The `%d` verb suits the field because it is an integer, and the release note can quote that value directly.